**Create a Credential: the returned object**

Create a Credential, POST `/v1/vaults/{vault_id}/credentials`, is a beta Managed Agents endpoint of the Claude API that adds a credential to the vault named in the path. It answers with a `BetaManagedAgentsCredential` object, which represents a credential stored in a vault. That object's `type` is `"vault_credential"`, and its unique `id` begins with the prefix `vcrd_`, as in `vcrd_011CZkZEMt8gZan2iYPQfSkw`. Sensitive fields are never returned in responses, so the tokens and secrets sent in the request do not come back.